Long waits on builds, scripts, and test runs can take up much of a task handled by Claude Opus 5.6. An application can respond by timing each command. If one exceeds 15 seconds and no reminder has gone out within the last minute, the application adds a short instruction telling the model that a command was slow and that such commands should finish sooner. Earlier instructions are left in the history and are not removed. This instruction is the slow-command reminder, and it is delivered as a system message.